**Our prospects usually hold several accounts at different custodians. Am I right that the analyst handoff template in Claude for Financial Advisors gives each account its own block?**

That's correct. In the plugin's prospect-intake skill, the template's Per-Account Line Items section carries the instruction "(repeat this block per account)". A block opens with the account type/registration and the custodian/provider. The next line gives the statement/export date and any restrictions, such as in-service withdrawal rules or vesting. An account without restrictions is marked "none noted". A holdings table follows, with this header:

```
| Holding | Shares/Units | Value | Cost Basis | Fees |
|---|---|---|---|---|
```

The Holding column takes a ticker or fund name, Shares/Units takes a quantity, and the remaining three columns take dollar amounts.